Filling in Terraform variables for a comic-script drafting tool, a developer types the repository's name and the GitHub organization's name where the federation rule asks which repository to trust. A colleague points out that names aren't what those fields hold.

In an `anthropic_federation_rule` for GitHub Actions, managed with the Anthropic Terraform provider on the Claude API, the `repository_id` and `repository_owner_id` claims take numeric IDs held in strings. One command finds both:

```bash
gh api repos/example-org/research-agents --jq '.id, .owner.id'
```

The developer swaps `example-org/research-agents` for the full name of her own repository. The output gives the repository's ID first and its owner's ID second. She declares `github_repository_id` and `github_repository_owner_id` as string variables, sets them to those numbers, and uses them in the rule's `match` claims as `repository_id = var.github_repository_id` and `repository_owner_id = var.github_repository_owner_id`.